The Rocket Lawyer plugin for Claude, which gives users access to Rocket Lawyer's attorneys inside Claude, requires a Rocket Lawyer account. Its marketplace listing states the condition this way: "Requires a Rocket Lawyer account (free to start)." There are two ways to meet it. Someone who already holds a Rocket Lawyer membership can link it, and someone who has none can create one from within Claude.